**Permissions tab: adding refresh tokens for linked customers**

**Offline access**, a switch on a Linked billing app's **Permissions** tab in the Claude Console (beta), lets the app request refresh tokens. For a customer who linked without one:

1. Turn on **Offline access**.
2. Have the customer approve again, with their existing user profile and no unlinking, asking for `billing:attribution offline_access`.
3. Overwrite the stored connection ID with the new one that the code exchange returns.

The code exchange is the step where the back end trades a one-time code for a connection.